A student's count for a client's response ends on a Saturday, and the papers came by mail. Does the first day count, does the weekend move the date, and does mailing add time?

The California plausibility-band file in Anthropic's legal-clinic plugin (Claude for Law School Clinics), which lists rough deadline windows, says computation-of-time rules apply to every entry. In California courts, CCP § 12 excludes the first day and includes the last. Section 12a extends to the next court day if the deadline falls on a weekend or holiday, and § 1010.6 / § 1013 provide service-method extensions for mail, fax and electronic service.

In federal courts, FRCP 6(a) covers calendar-day counting and the weekend/holiday extension, while FRCP 6(d) gives a 3-day mail extension where applicable. The student applies these rules herself, verifies the citations, and always confirms local rules.